**Letting each batched question get the reasoning it needs**

A tutoring company wants worked solutions for thousands of math problems overnight. Some are one-liners and some are long proofs, and the developer has been pasting "think harder" into the prompts by hand.

The Claude API's Message Batches API (`POST /v1/messages/batches`) processes many Messages requests at once, and each request's `params` accepts an optional `thinking` parameter. To have Claude decide when and how much to think, she sends:

```json
"thinking": {"type": "adaptive"}
```

To fix the amount herself, she uses manual extended thinking, which needs a `budget_tokens` of at least 1,024:

```json
"thinking": {"type": "enabled", "budget_tokens": 1024}
```

The accepted `type` values differ by model, and so does the behavior when `thinking` is left out. She should check how her chosen model treats thinking before filling the batch with either form.